**`print_summary(result)`**

`print_summary` takes the dict that `run_team` returns in the Python Claude Cookbook notebook "Multi-agent teams under latency pressure and budgets" (September 18, 2026) and prints an overview of the run. The header gives the wall-clock seconds, the latency budget when the run had one, and the number of helper agents spawned, followed by the answer. Each agent's tool-call counts come next, and a `TOTAL` line gives the total task-tool calls.

```python
result = await run_team(QUESTION, latency_pressure=True)
print_summary(result)
```